Repository conventions, environment setup and project-specific behaviors need a place to be written down when a team uses Claude Code, the agentic coding tool from Anthropic. The file that holds them is named CLAUDE.md. Such files become more valuable when teams share them systematically, according to Anthropic's article "How to scale agentic coding across your engineering organization," which also lists building them among its suggested pilot activities.